**Q: We serve many tenants and reuse some agent context between them. I suspect one user's ordinary chats could taint what a later user gets. Is that a real attack?**

Your suspicion is correct. Anthropic's "Zero Trust for AI Agents" guide calls it shared context poisoning, an attack that exploits reused or shared contexts in multi-tenant environments. Attackers inject data through normal interactions, and that data influences later sessions.

A new user session may inherit the poisoned context. The guide lists the possible consequences as misinformation, unsafe code execution or incorrect tool actions.